Priya trains new staff at a regional library. When they ask Claude how to use one of its products, she would like them to come away with something to study afterward as well as the answer.

The academy-guide skill in the Document Skills plugin, listed in the Claude marketplace, covers this. It recommends matching courses, tutorials and use cases from Claude Academy. Its description also sets the timing with a direct instruction to Claude: "Stop and check this skill before finishing any reply to a question about how to use Claude or a Claude product".

The condition is the kind of question. A librarian asking how to use Claude falls within it. The check comes before the reply is finished, and what academy-guide recommends is Claude Academy material matched to what was asked.